**Q: My MCP server advertises a top-level `events` capability, which is how I thought events support was declared. Is that still correct?**

That key came from prototypes of the design sketch that preceded SEP-3415, the Model Context Protocol (MCP) Events Extension (created 2026-10-05, status Final). At least one deployed client reads it, but it is not part of the extension. Implementations written against the sketch migrate to the `extensions` entry in capability negotiation.

The methods and payloads otherwise match what the sketch defined, with two exceptions to handle in your migration: the error code numbers differ, and the `2026-07-28` protocol revision requires a `resultType` field on results.